Priya runs a support agent for a furniture retailer, and her finance lead wants to know how many tokens the agent's fixed setup takes before a customer types anything. That fixed part, the system prompt plus the tool definitions, is called the static prefix.

The Claude API's token counting method measures it. The Claude Cookbook's Cost Optimization guide, published August 9, 2026, does this in the Anthropic Python SDK by sending the real system prompt and tools with a minimal placeholder user message, then reading `.input_tokens` from the result:

```python
import anthropic

client = anthropic.Anthropic()
n_tokens = client.messages.count_tokens(
    model=MODEL,
    system=SYSTEM_PROMPT,
    tools=TOOLS,
    messages=[{"role": "user", "content": "hi"}],
).input_tokens
print(f"Static prefix (system + tools): {n_tokens:,} tokens")
```

Priya sets `MODEL`, `SYSTEM_PROMPT` and `TOOLS` to her agent's own values. Because the message is only "hi", the number reflects the prefix rather than a real conversation.